The last 30 days of LinkedIn posts are the raw material from which TechWolf's Content Studio plugin draws ideas for opinion pieces. Finding opinion topics, brainstorming article ideas and cross-pollinating content between LinkedIn and opinion pieces are the requests this covers, as described on the Claude plugin marketplace. The skill responsible is named `brainstorm-opinion`.